**`SignatureDoesNotMatch` from a mismatched key pair**

`SignatureDoesNotMatch`, returned by AWS on a Claude Tag **AWS SigV4** custom connector, means the request AWS received doesn't match the one signed by Agent Proxy, the component that signs Claude's outbound AWS requests. One check is whether the access key ID and secret access key belong to the same IAM identity. The form is write-only, so a partial update can leave them mismatched. Re-enter the access key ID, secret access key, and session token together.